An IT administrator, Renée, noticed that tool servers which staff had added under Settings > Developer in Claude Desktop were running again in Chat and Cowork, although her block list had stopped them earlier.

Claude Desktop v6.28899.2 (2026-11-19) changed Claude Code's managed `allowedMcpServers` and `deniedMcpServers`, the allow and deny lists for MCP servers, back to how they were before 6.6395.0. In Chat and Cowork they don't apply to servers under Settings > Developer, so servers that had been stopped run again. To apply the lists there, Renée sets `desktopMcpServersListScope` to `all` in the same place where she sets those two keys:

```json
"desktopMcpServersListScope": "all"
```

Without that key, her deny list leaves those servers alone in Chat and Cowork.